Three visual jobs sit on Dele's list this week at a small software company: a picture of how the services connect, a rough layout for a new settings screen, and a chart of the steps in a refund request. He would rather describe each one than draw it from scratch. The tldraw plugin on the Claude marketplace covers all three. According to its listing, a user can ask for a flowchart, an architecture diagram, a wireframe, or a mind map, and it appears. Dele asks Claude for an architecture diagram of the services, then a wireframe (a bare outline of a screen's layout) for the settings page, and then a flowchart of the refund steps. A mind map, the fourth type that tldraw's listing names, would suit his next brainstorming session.